A piano teacher finds percentages hard to follow in the abstract and wants to see real-looking numbers before trusting what she is told she owes for Social Security and Medicare as someone who works for herself.

The tax-season-organizer skill in Anthropic's Small Business plugin includes a worked example of self-employment (SE) tax, using 2025 rates and an illustrative net profit of USD 80,000:

```
Net profit:      USD 80,000
SE tax base:     USD 80,000 × 92.35% = USD 73,880
SE tax:          USD 73,880 × 15.3%  = USD 11,304
Deductible half: USD 11,304 ÷ 2      = USD 5,652
```

The first step shrinks the profit to the base on which the tax is charged, USD 73,880. The second applies the combined 15.3% rate and gives USD 11,304. The third halves that to USD 5,652, the portion that reduces taxable income. The teacher can repeat the same three steps with her own profit.